**Q: I changed which tools the healthcare plugin's reader agent gets. I figure `bun test` covers that and I'm done?**

It doesn't cover that case alone. In anthropics/healthcare, `servers/documents/test/schema.test.ts` guards the documents server's tool schemas against draft-07 JSON Schema output, and the contracts `verify` skill says to run `bun test` after touching any tool's inputSchema. After changing agent tool lists, the skill says to spawn a real agent:

```
claude --plugin-dir <plugin> -p "spawn subagent_type 'healthcare:documents-reader-cli' …" --allowedTools Agent
```

The API validates tool schemas, which must be draft 2020-12, when an agent spawns. A bad schema appears at that point as "agent terminated early: input_schema is invalid".